**Q: How do I check someone in or out of a Zoom workspace booking, see one person's bookings, and find spaces released after a timeout?**

Three operations under the Workspaces tag of the Zoom Rooms API cover this, as listed in the partner-built Zoom plugin's `rooms.md` inventory (repository anthropics/knowledge-work-plugins):

```
POST /workspaces/events
GET  /workspaces/users/{userId}/reservations
GET  /workspaces/released_workspaces_by_timeout
```

The first, `reservationEvent`, handles both checking in to and checking out of a reservation. The second, `userListReservations`, returns the workspace reservations of the user given by `userId`. The third lists workspaces released by timeout, and its operation ID is spelled `getWorksapceReservationReleaseInof` in the inventory. Prefix each path with `https://api.zoom.us/v2`.